An engineering manager keeps a spreadsheet of MCP features slated for retirement, with a separate countdown for each one starting on the day its proposal was approved. The dates scatter across the calendar and make planning hard.

The Model Context Protocol's lifecycle policy, SEP-2596 (created 2026-04-17, Final), was designed to avoid that scatter. It starts the deprecation clock at the release of the specification revision that marks features Deprecated. As a result, every feature deprecated in the same revision shares one earliest removal, meaning the first revision released as Current on or after the minimum deprecation window ends. None of them carries a date derived from when its own SEP happened to land.

She can group her rows by revision and plan one migration effort per group. Any changes made after SEP-2596 was finalized show up in the current specification instead.